**Download CSV** exports figures from the beta **Analytics** page in the Claude for Government tenant admin portal. Load the days and organizations to cover, click it, and choose a file:

* **Totals**: one line for all selected organizations together.
* **By organization**: a line per selected organization, even one with no usage.
* **By organization, product, and model**: a line for each organization, product, and model with usage.
* **By billing account**: a line per billing account with a selected organization, offered if the tenant's organizations use more than one billing account.
* **This table**: the loaded table, for ranges of up to 31 days.